Two intuitive fixes for stray markup are poor choices on Claude Opus 5 when thinking is disabled. Forbidding the model to think or reason increases the problem, and any system prompt line of that kind should be deleted. Banning thinking tags by name is weaker than a rule that names no particular tag, such as:

```text
Do not include internal or system XML tags in your response.
```

The artifact these choices affect is internal XML tag leakage, in which Claude Opus 5 emits `<thinking>` or other internal tags into its visible response.